Marco maintains a large configuration file. He notices that Claude opens it a second time before changing one line, although it had looked at the file a minute earlier.

The first look was cut short with a `PARTIAL view` notice. Claude Code's Edit tool has a read-before-edit check, which expects Claude to have read the file in the current conversation, and a truncated read carrying that notice does not satisfy it.

How strict the check is depends on the model. Claude Opus 4.6, Claude Haiku 4.5, and older models must always read the file first. Models newer than those can edit a file they haven't read, provided two conditions hold: reading it would not trigger a permission prompt, and the Read tool is available in the session.